Base64 and `file_id` are the two alternatives to a URL for a file whose hosted content can change during a Claude API conversation. They matter on models with preserved thinking, where altering an earlier message can invalidate the thinking after it, fail the prefix check and bring a 400 error. Because the API compares the bytes it fetched from a URL, an unchanged link is no protection when the content behind it moves. Choose one of the two forms on the first request that includes the file.